Wherever progress updates are offered, their status is beta. The feature, which shows the notes Claude writes between tool calls, is supported on these platforms:

- Claude API
- Claude Platform on AWS
- Amazon Bedrock, and Amazon Bedrock (bedrock-runtime)
- Microsoft Foundry
- Claude Models on Google Cloud (Anthropic managed)
- Claude Models on Google Cloud (Google managed)

On bedrock-runtime, the `thinking-display-updates-2026-08-18` beta goes in the `anthropic_beta` array of the request body.